A "Utility scripts" heading in an Agent Skill's instructions collects the Skill's pre-made scripts. Each entry can give the script's name, a one-line purpose, the exact command and the format of the output, as in this markdown entry for a PDF Skill:

````markdown
## Utility scripts

**analyze_form.py**: Extract all form fields from PDF

```bash
python scripts/analyze_form.py input.pdf > fields.json
```

Output format:
```json
{
  "field_name": {"type": "text", "x": 100, "y": 200},
  "signature": {"type": "sig", "x": 150, "y": 500}
}
```
````